**What kinds of marks can Claude put on a PDF with the pdf-viewer plugin?**

The view-pdf skill in Anthropic's anthropics/knowledge-work-plugins repository supports ten annotation types. Text markup uses `highlight`, `underline` and `strikethrough`, all placed with `rects`. Written comments use `note`, a sticky-note comment, or `freetext`, visible text on the page; both take `x`, `y` and `content`. For shapes, `rectangle` and `circle` take `x`, `y`, `width` and `height`, while `line` takes `x1`, `y1`, `x2` and `y2` and draws lines or arrows. A `stamp` takes `x`, `y` and `label`, with optional `color` and `rotation`, for labels such as APPROVED, DRAFT or CONFIDENTIAL. The tenth type is `image`, used for signatures, initials and logos.